The `/law-student:bar-prep-questions` skill in Anthropic's claude-for-legal law-student plugin takes a student's study schedule into account when one exists. In that case it tells Claude to weight the bar practice questions toward whatever is on the schedule for the current week. The skill sums up the result in four words: "Fresh material gets drilled."